**Troubleshooting checklist: SPIFFE federation in the Anthropic Python SDK**

Use these checks when a Python workload cannot exchange its JWT-SVID, the signed JWT that SPIRE issues for its SPIFFE identity, for a Claude API access token under Workload Identity Federation.

**Which route is the workload on?** The SDK reads the JWT-SVID either from a file maintained by the spiffe-helper sidecar or from a token provider that queries the SPIFFE Workload API. The file needs the least code and is available in all SDK languages. The provider needs no helper but depends on a Workload API client library, such as py-spiffe for Python or go-spiffe for Go.

**File route.** A bare `anthropic.Anthropic()` draws on five variables: `ANTHROPIC_IDENTITY_TOKEN_FILE`, `ANTHROPIC_FEDERATION_RULE_ID`, `ANTHROPIC_ORGANIZATION_ID`, `ANTHROPIC_SERVICE_ACCOUNT_ID` and `ANTHROPIC_WORKSPACE_ID`. Check that the first names the path spiffe-helper writes, for example `/var/run/secrets/anthropic.com/token`. The SDK reads that file anew for each token exchange, so it uses the most recently rotated SVID.

**Provider route.** Verify `SPIFFE_ENDPOINT_SOCKET`, because `JwtSource()` finds the SPIRE Agent socket there. Then confirm that `audience` is a set of strings and that the function returns `.token`:

```python
from spiffe import JwtSource

jwt_source = JwtSource()


def fetch_jwt_svid() -> str:
    return jwt_source.fetch_svid(audience={"https://api.anthropic.com"}).token
```

**The rule does not match the workload.** Compare the workload's SPIFFE ID with the federation rule's `subject_prefix` and correct it to the most specific value possible. Widening it to `spiffe://prod.example.com/ns/inference/*` is a suitable fix only if every workload registered under that path is meant to share the same Anthropic service account.